**Q: I sent out a batch of Pine Labs payment links last month. As I understand it, Pine Labs Payments Assistant only checks them one at a time. Is that so?**

No, a single lookup is only one of two options. Pine Labs Payments Assistant, the Claude marketplace plugin that connects Claude to your Pine Labs merchant account, retrieves payment link details and current status either individually or as a date-range report. For your case, the date-range report fits: ask Claude in plain language for the payment links across last month's dates. When you want to follow up on one particular link, ask for that link alone to see its details and current status.